A biostatistician is about to run a protocol-writing workflow for the first time and wants to know what happens in the opening moments, and whether work begins before she has agreed to it.

In the clinical-trial-protocol-skill from Anthropic's life-sciences repository, the orchestrator (the main SKILL.md file that coordinates the steps) gives Claude a "SIMPLE START" approach, marked as critical. Claude is told to display the welcome message first. Next it is to ask the user to confirm, yes or no, that they are ready to proceed, and to wait for that confirmation. Only then does it jump directly into the full workflow logic and automatically run the subskills, the individual steps of the workflow, one after another.

Under these instructions she should expect a greeting and a question before any step of the protocol work runs.